Priya trains new hires at a family-owned insurance agency, and one of them asked how Claude came to both know so much language and respond to requests in a cooperative way. Priya had assumed it was all one process and wanted to explain it correctly in her next onboarding session.

Large language models like Claude are trained in two stages, and each stage accounts for part of the new hire's question. The first stage is pre-training, in which the model learns patterns from billions of examples. The second stage is fine-tuning, in which the model learns to follow instructions helpfully. Priya can present the order plainly: pre-training comes first and supplies the patterns, and fine-tuning follows and shapes the model into something that acts on what a person asks.